Refusal and unavailability are different things for encryption key webhooks on Claude Platform. When your key management service (KMS) repeatedly turns down Anthropic's use of a customer-managed encryption key, as happens once the key is disabled or Anthropic's access is taken away, organization webhooks (beta) send `external_key.failed`. When the KMS is down or timing out, nothing has been refused, so neither that event nor `external_key.recovered` is certain to come. You also can't request a test delivery, since only an actual refusal starts these events.